**Continuing Claude Design work in partner apps**

Work begun in Claude Design can be carried on elsewhere, and three partners each stressed a different benefit. Full editability after the move was the point made by Gamma, which said it built the connection with Anthropic. Early team refinement of a concept on a shared canvas built for collaboration was Miro's point. Going from a first prompt to usable work on an AI and design platform is what Canva reported of its users.